**How to run the outbound document check in Claude for Manufacturing**

The Claude for Manufacturing plugin applies a check to the documents that it prepares for outsiders: the customer quote and the supplier RFQ (request for quotation) package. The procedure has three steps.

**Step 1: Wrap the document.** Emit it between explicit delimiters, and put nothing internal inside them.

```
=== CUSTOMER QUOTE — SENDABLE ===
…
=== END ===
```

```
=== SUPPLIER RFQ PACKAGE — SENDABLE ===
…
=== END ===
```

**Step 2: Keep internal material outside.** Internal notes, assumptions about pricing policy, candidate supplier lists, what the plant pays today and the figures block all belong outside the sendable block. The internal cost sheet is marked off as well, so nobody has to guess which of the two documents is which:

```
=== INTERNAL COST SHEET — NOT FOR CUSTOMER ===
…
=== END ===
```

**Step 3: Read the sendable block alone before sending.** Reject it if any of the following appears:

- a rate value, whether read from an `MFG_*` environment variable or from the plant profile, and whether confirmed or a placeholder
- a figure that equals one of those rates times something
- the word "margin" in any form, including a margin percentage or a margin line
- any account of how the price was reached, such as a default rule, a customer-specific rule or a discount tier
- the name of any customer other than the addressee
- in a supplier package, another supplier's name or a target price
- a unit price, PO (purchase order) number or total drawn from the plant's purchase-order history

The purchase-history item has a stated reason: a competing supplier wants to know what the plant pays its current source more than any other number.